Prompt caching, as described in Lydia Hallie's August 2026 Claude Code article, applies when a request starts with exactly the same tokens as one the server just saw. The server keeps the state for that shared beginning and prefills (processes as fresh input) only what follows. A cache read costs a fraction of the input price, because the state is loaded instead of computed. A cache write costs more than normal input, up to 2x, but it happens once per token, while the cheap reads recur on every later turn.